**Q: I'm about to hook a few outside services up to Claude through connectors. What should I watch for? A couple of them have the checkmark, if that matters.**

The same precautions apply to every connector built by someone other than Anthropic, whether it is Verified (the checkmark), Community or Custom.

Before connecting, consider who runs the server, and go ahead only with developers and organizations you trust. During authentication, read the permission scopes the connector requests carefully. After connecting, monitor for unexpected changes in how its tools behave.

That last step matters because the developer controls which tools a connector exposes and can change them at any time, and Anthropic neither runs a third-party connector's servers nor controls how it handles your data.